Guessing at setting names has not worked for the developer of a warehouse safety-report agent, who wants to change the install beyond its starting configuration. The agent runs on self-hosted Claude Managed Agents, deployed to Kubernetes with the two Helm charts from the release archive.

The chart values are explained in comments inside the extracted archive, with one file per chart. Comments in `kubernetes/server/chart/values.yaml` cover the server chart, `cma-server`, which applies the database schema and runs two servers behind a Service. Comments in `kubernetes/chart/values.yaml` cover the sandbox chart, `cma-sandboxes`, which runs the dispatcher and the sandbox pods where a worker runs the agent's shell and file tools.

The paths are easy to mix up: the one with `server` in it is for the server, and the shorter one is for the sandboxes.